The checklist on a whiteboard at a beekeeping-supplies shop reads: who may get in, as whom, where, with what scope, for how long. Its developer wants the GitHub Actions release job to call Claude on those terms without a stored key.

A workload identity federation rule in the Admin API holds each answer. In the Python SDK:

```python
client.beta.organization.federation.rules.create(
    name="gha-deploy",
    issuer_id=issuer.id,
    match=match,
    target={"type": "service_account", "service_account_id": sa.id},
    workspace_id="wrkspc_...",
    oauth_scope="workspace:developer",
    token_lifetime_seconds=600,
)
```

Here `issuer` is the federation issuer and `sa` the service account, both created beforehand, and `match` is a dictionary with the audience and claims a job must present. The values `"workspace:developer"` and `600` are examples. API keys are rejected: the call requires an `org:admin` OAuth token in `ANTHROPIC_AUTH_TOKEN`. If `ANTHROPIC_API_KEY` is set as well, the SDK uses the API key.